# Report Review: Hand-Over From a Claude API Latency Search

A draft report summarized a measured latency search, a staged comparison of speed changes to a Claude API workload on an eval. The search ran until its budget reached the amount held back for the final re-run. These are the review comments.

**The table shows only the recommended setup.** The hand-over needs four kinds of column side by side: both results (fastest eligible at no more than today's cost, and fastest eligible within the cost limit), their ties, and the baseline, which is the current setup. For each, give seconds at the chosen percentile, the second wait if one is limited, quality, cost per task and the count of full passes.

**The headline numbers come from the early sweep.** Replace them. Reported figures come from the final re-run, a fresh full pass holding each result, up to two ties and the baseline, run on the set-aside tasks where those exist.

**The shares were rescaled to total the overall gain.** Undo that. A share records how seconds, quality and cost per task move when one kept change alone is removed from the result. Interaction between changes means the shares can fail to add up, and that is acceptable. List every kept change's share beneath its result.

**One change has an empty share cell.** If the search ended before that change was removed, show the ratio from its own measurement and label it as such. Do not spend more just to fill the cell.

**Untested work is not mentioned.** Every report, however the search ended, lists untried levers, unrun configurations and uncrossed combinations, each with its expected size and the price of testing it.